The maker of a crossword helper needs Claude's cell positions to match the uploaded grid pixel for pixel, and would take a failure over a silently shrunken picture. The open question is where in the request to say so.

In a Claude Messages request, the instruction lives on the image content block, in an optional `transformations` object beside `type` and `source`:

```json
{
  "type": "image",
  "source": { "type": "base64", "media_type": "image/png", "data": "..." },
  "transformations": { "oversized_image": "error" }
}
```

Here `source` carries the embedded PNG, with its base64 bytes in `data`. The value `"error"` opts this block out of automatic resizing: if the grid would be resized, the API returns a 400 `invalid_request_error`. Omitting the field gives the default, `"downsize"`, which keeps automatic resizing. The setting covers only the block that carries it.